Finding coverage gaps, triaging failures to their root cause, telling flakiness from regression and gating release readiness are four of the jobs that one Claude marketplace listing claims for its Qase plugin. The same listing adds a visual quality pulse for any period, impact analysis of a branch with a regression checklist, and matching autotests to Qase cases by meaning. The plugin making these claims is Quality Supervisor.